To watch how the cost of a Claude Managed Agents (beta) session built up over time, or to compare spend with the session's budget if one was set, open the session viewer in the Claude Console. Those figures appear alongside the session's details and metadata on the Session tab. That tab sits with Events, Tools, Resources and Threads in the five-tab, resizable side panel named the Inspector.